**I'm nervous about running the Claude for Government Web import. Does it move my chats out of the web app? And what do I do if it fails?**

The import from Claude for Government Web (the web app) into Claude Desktop only copies data. It is a copy of your conversations and projects rather than a move.

If the import fails, try it again: open **Settings** in Claude Desktop, go to the **Import & export** page, and click **Import…**. If it keeps failing, or something is missing afterward, ask your administrator. Some content is left out by design, including projects other people shared with you and files other people added to your projects.